Marcus manages cloud accounts for a company that has one account in AWS China, one in AWS GovCloud (US), and several ordinary commercial accounts. A colleague asks him which account should hold the IAM role that Claude will use from Slack, so that nobody has to store access keys.

The feature they want is Claude Tag's AWS role connection, where Claude signs in to an IAM role with a short-lived identity token. It accepts roles in the standard AWS partition only. A role in the GovCloud (US) or China partition can't be connected. Marcus should create the IAM identity provider and the role in a standard-partition account, giving an ARN such as `arn:aws:iam::123456789012:role/ClaudeTag`. An organization Owner, or an admin with full Claude Tag management permission, then enters that ARN under **Cloud roles**.